**Some customers passed the ZDR criteria Anthropic approved for us in writing, and some didn't. What type do I mark the first group with, and is the second group simply out?**

When you mark end customers who meet the criteria Anthropic approved in writing, set the type to `policy`. Each one you mark needs a user profile on Claude Platform. The second group isn't out yet: check those end customers against Anthropic's eligibility list too. An end customer that appears on the list and has a direct agreement with you is eligible for zero data retention (ZDR), even though it missed your approved criteria.